# Questions to ask before reorganizing folders connected to Claude

Claude reaches a folder connected to a cloud session by its location, so tidying up your files can cut the session off. Claude Desktop on macOS 14 or later can offer to keep a renamed or moved folder connected (6.6395.0 or later for sessions Anthropic hosts, a newer version on an organization's own servers). It makes the offer only if it can identify the folder as the same one and show both locations in full.

**Can I move the folder to an external drive?**
Claude Desktop doesn't ask when a folder moves to another drive or volume. It also stays silent when the folder goes to the Trash or when its drive is disconnected.

**My folder is on a network drive. Will a rename be picked up?**
No. Folders on network drives get no prompt, and neither do folders on a drive that isn't in a Mac format.

**Does the new name matter?**
It does. Symbols, emoji, many spaces, or great length in either the old or the new location prevent the prompt.

**I connected the folder through a symbolic link. Is that a problem?**
Yes, a folder connected that way gets no prompt after a rename or move.

**Are some destinations excluded?**
Moving the folder into a protected folder, or into one your organization doesn't allow, means Claude Desktop won't ask.

**What if I need to make one of these moves anyway?**
Make it, then connect the folder to the session from its new location. Until you do, Claude can't reach it.